Intelligence, speed and cost trade off against each other when a team selects a language model, and different applications weight them differently. Anthropic's Claude lineup addresses this with three distinct families, each striking its own balance among those factors. The family built for the highest intelligence is Claude Opus, the one built for the fastest responses is Claude Haiku, and the balanced option is Claude Sonnet.